**First week with the Claude API. A code reviewer asked if my model string is a pinned snapshot or an alias, and I had no idea. What should I read?**

Go to "Model IDs and versioning" in the Claude Platform docs, at https://platform.claude.com/docs/en/about-claude/models/model-ids-and-versions. That page describes how Claude model IDs work, along with aliases and pinned snapshots, which are the two terms your reviewer raised.

A model ID is the string that identifies a model on a given platform, and it can differ between platforms. Claude Fable 5.1, for example, is `claude-fable-5-1` on the Claude API and Microsoft Foundry, `anthropic.claude-fable-5-1` on Amazon Bedrock, and `global.anthropic.claude-fable-5-1` on Amazon Bedrock (bedrock-runtime). The model's overview page lists those strings, while the versioning page explains the scheme behind IDs.